The `thinking` field is optional when the goal is simply to have Claude reason before it answers in the Messages API, because thinking is on by default. The field becomes necessary where thinking is off by default: there the request must set it to turn the feature on. Defaults and accepted values depend on the model. This Python SDK call sets the field explicitly for Claude Opus 5.6:

```python
response = client.messages.create(
    model="claude-opus-5-6",
    max_tokens=16000,
    thinking={"type": "adaptive"},
    messages=messages,
)
```